Campers can't open a chat with a campground's reservation assistant, because every start attempt returns a 400 error. The developer confirms that the assistant's own model is current and doesn't know where else to look.

Model retirement can block session creation in Claude Managed Agents (beta) from three places. The agent version's own model may be retired. Its advisor model, the second model that it consults, may be retired. Or the agent may list another agent that uses a retired model.

Here the reservation agent lists a trail-conditions agent that was never upgraded. Order matters for the repair: update the trail-conditions agent first, then update the reservation agent so that its list references the new version. In the other two cases, update the agent itself and resend the model settings to keep. If the code pins a version when creating sessions, pin the new one.